**Learning from the first Claude users at a nonprofit**

To capture lessons learned from an early Claude pilot, a nonprofit holds 30-day retrospectives. To follow progress and see which use cases emerge, it sends out baseline surveys. For continuing conversation among staff, it opens channels in Slack or Teams. All three practices are implementation tips that the Claude for nonprofits admin guide attaches to its second phase, Activation, which covers first users and early wins.